Novelists spend whole afternoons in a co-writing tool, and their chats with Claude grow enormous. The developer's workaround is a job that counts tokens, asks for a recap of the oldest chapters discussed, and splices that recap into the history by hand.

Compaction, a beta feature of the Claude API, does that work server-side. When input tokens reach the compaction trigger, which defaults to 150K, earlier context is summarized automatically. It is available on Fable / Mythos 5/5.1/5.2, Opus 4.6+, and Sonnet 4.6+.

In the TypeScript SDK, the tool calls `client.beta.messages.create` with `betas: ["compact-2026-01-12"]` and `context_management: { edits: [{ type: "compact_20260112" }] }`. The API then returns a `compaction` block in the response. The app must pass that block back on later requests, which it does by appending all of `response.content` to the history.